**Path, tuple or file object: comparing the `file` argument in Claude Files API uploads**

In the `anthropic` Python SDK, `client.files.upload()` stores a file for later use in Messages API requests. The method lives under `client.files` on an ordinary `anthropic.Anthropic()` client. The Files API is out of beta, so no beta header is involved, but the SDK must be version 0.124.0 or later. The `file` argument comes in three forms.

| Form | Who opens the file | What distinguishes it |
|---|---|---|
| `pathlib.Path` or another `PathLike` | The SDK reads it | Short to write, and async-safe with `AsyncAnthropic` |
| `(filename, content, content_type)` tuple | The caller supplies the content | States the filename and content type explicitly |
| Open binary file object | The caller | Uses a file that is already open in binary mode |

```python
import anthropic
from pathlib import Path

client = anthropic.Anthropic()

by_path = client.files.upload(file=Path("report.pdf"))

by_tuple = client.files.upload(
    file=("report.pdf", open("report.pdf", "rb"), "application/pdf"),
)

by_object = client.files.upload(file=open("report.pdf", "rb"))
```

A path suits a file that sits on disk, and it is the form to reach for in code built on `AsyncAnthropic`, the asynchronous client. The tuple suits code that wants to name the file and declare its type, as `application/pdf` does above.

Whichever form is chosen, the call returns an object that describes the upload. `id` is what goes into a message's content block as `file_id`. `size_bytes` reports the size in bytes. `expires_at` holds the expiry time, and it is `None` for the three uploads shown because none of them set an expiry.

```python
print(f"File ID: {by_path.id}")
print(f"Size: {by_path.size_bytes} bytes")
```